**Crossing 100,000 prompt tokens changes the price tier**

Half a cent ($0.005 USD) covered a full prompt cache read of a 101,000-token conversation in an Anthropic test on the Claude Messages API in October 2026. Breaking the cache raised the prompt-side cost of that request to $0.052 USD with a top-level effort change and to $0.063 USD with an edited system prompt. The model was Claude Haiku 5.5, and because each request exceeded 100,000 prompt tokens, all three amounts reflect its long context prices.